Keeping each customer's data in the right region of a multi-tenant Zoom app can start from the account's `data_residency_region` value in its account info. In one example mapping, US goes to `us-east-1`, EU to `eu-west-1`, AU to `ap-southeast-2` and IN to `ap-south-1`; any other value falls back to `us-east-1`. The chosen region selects the storage client:

```javascript
async function storeData(accountId, data) {
  const region = await getStorageRegion(accountId);
  const regionalStorage = getStorageClient(region);
  
  await regionalStorage.put(data);
}
```

The mapping lives inside `getStorageRegion()`, example code from the Marketplace Publishing & ISV Guide in the partner-built Zoom plugin of Anthropic's knowledge-work-plugins repository.